**Q: I wrote handlers for a reply tool in my TypeScript channel server, but my capabilities only list `claude/channel`. Isn't that enough for Claude Code to find the tool?**

It isn't. The `claude/channel` entry registers the notification listener for inbound events. Tool discovery depends on a separate, standard MCP capability, `tools: {}`. A two-way channel declares both in the `Server` constructor from `@modelcontextprotocol/sdk`:

```ts
capabilities: {
  experimental: { 'claude/channel': {} },
  tools: {},  // enables tool discovery
},
```

Both values are always empty objects. `tools` sits beside `experimental`, not inside it. With that entry present, Claude Code knows your server offers tools, including the reply tool Claude uses to send messages back. A one-way channel, which only forwards events, omits `tools`. Channels are in research preview.